The `/sprint-planning` skill, part of the product-management plugin in Anthropic's anthropics/knowledge-work-plugins repository, recommends "One clear sprint goal" among its tips. Its reasoning is stated as a test: "If you can't state it in one sentence, the sprint is unfocused." The skill's sprint plan template matches this advice by asking for the goal as one clear sentence about what success looks like.